**The `traces:` hash and its `content_mode:` key (Ruby)**

`traces:` is a nested hash within the `open_telemetry:` option of `Anthropic::Client.new` in the Anthropic Ruby SDK. It holds `content_mode:`, the key that sets the client's OpenTelemetry content mode. The value is written as a Ruby symbol, for example `:content`. From the outside in, the order is `open_telemetry:`, `traces:`, `content_mode:`.

```ruby
client = Anthropic::Client.new(
  open_telemetry: {traces: {content_mode: :content}}
)
```